**Briefing: The DirectBooker Plugin's Tools and Its Pitch**

*What it is.* DirectBooker is a hotel plugin for Claude. Its entry in the Claude marketplace, at claude.com/marketplace/plugins/directbooker, carries an "Add to Claude" button and sums up the plugin's scope as search, availability and reservations. Its purpose is to help a user find a hotel and then book it direct with that hotel.

*What it provides.* The marketplace entry lists seven tools under these exact names:

1. `hotel-search`
2. `hotel-details`
3. `hotel-availability-lowest-direct-rate`
4. `hotel-lookup-by-name-and-coordinates`
5. `hotel-lookup-by-google-place-id`
6. `hotel-photos`
7. `create-context`

Six of the seven names begin with `hotel-`, and `create-context` is the exception. Two of the six are lookup tools, one named for a hotel's name and coordinates and the other named for a Google place ID.

*What DirectBooker claims.* The listing says the plugin unlocks member prices and special packages that are available only when a traveler books directly with the hotel. The condition matters: DirectBooker ties these offers to direct booking. Its headline makes a broader pitch, "Book hotels direct for better rates and better service," and its description closes with the line "Direct is best. Better rates, better service, better travel." These statements about price and service are DirectBooker's own claims about its plugin and about direct booking.